**Claude Code projects without a repository**

A Claude Code project is one ongoing conversation in which Claude starts a thread for each task, and it doesn't need a repository at all. Its cloud threads can still research, write documents, and write and run code in their own sandbox. The files they produce are delivered to the project's **Context** tab. If a task calls for a repository, any of the project's cloud threads can add one to itself. Projects are in public beta on Pro, Max, Ultra, Team, and Enterprise plans.